An engineer working on a helper in the Anthropic Ruby SDK needs to send a block from one API response back in the next request. He rebuilds it field by field from the object's reader methods, and one test blows up with `ConversionError`. CLAUDE.md in `anthropics/anthropic-sdk-ruby` describes this mistake as losing wire data on the way back to the API. Typed readers raise `ConversionError` for values that failed coercion, although `model[:key]` still holds the raw value. The fix is to carry the model object itself, or a copy of its raw hash, across into the new request.

Copying needs one precaution. `to_h` is the model's live storage, so it should be `dup`ed before any change:

```ruby
raw = model.to_h.dup
```

Without the `dup`, his edits would land in the model's own storage.